`platform_telemetry_destination_updated`, like its companion `platform_telemetry_destination_created`, changed what it stored on December 16, 2026. Both are activities in the Claude Compliance API Activity Feed. After the change, each destination URL was recorded as scheme, host, and any port only, for example `https://collector.example.com`. The change was not retroactive: activities recorded earlier kept the whole URL.